# Post-incident review: a settings change that broke a local Managed Agents stack

**System:** self-hosted Claude Managed Agents on the Docker Compose development stack, running with the release's mock sign-in provider so that the console could be tried. That provider gives an administrator's token to anyone who reaches it, so the stack held throwaway data only.

**What happened.** A developer edited `compose.config.yaml` to change a server setting and then ran `docker compose up` in the terminal that was closest to hand. Afterward, every agent turn failed.

**Finding 1: the wrong terminal.** That shell had been prepared for the `ant` CLI from the `compose` directory:

```bash
export ANTHROPIC_BASE_URL=http://127.0.0.1:8400
export ANTHROPIC_API_KEY=$(grep '^CMA_SERVER__API_KEY=' .env | cut -d= -f2)
```

Both lines are correct for `ant`: the first is the local server's address, and the second is the server API key, `CMA_SERVER__API_KEY`, as opposed to the Claude API key. Compose passed both variables on to the server, so the server sent its calls to itself and not to the Claude API. Running `docker compose up -d` again in the original Compose terminal, where the variables are not set, is the fix.

**Finding 2: a missing export.** The `ant` terminal had never run this line:

```bash
export COMPOSE_FILE=docker-compose.yml:docker-compose.oidc.yml
```

The export is limited to the terminal where it was entered. Any other terminal opened for `docker compose` has to repeat it.

**Finding 3: the wrong file and command.** In the stack with the mock provider, server settings are changed in `compose.config.oidc.yaml`, not in `compose.config.yaml`. The change is then applied with:

```bash
docker compose restart cma-server
```

**Actions.** Keep one terminal for `ant` and another for `docker compose`, repeat the `COMPOSE_FILE` export in each new Compose terminal, and edit the `oidc` configuration file while the mock provider is in use.